**Which Claude models take the fast setting on a self-hosted server**

Claude Opus 4.8 and Claude Opus 4.6 are both poor picks for a faster agent in self-hosted Claude Managed Agents. The server refuses the fast setting for Opus 4.8, as the Claude API also does, and Opus 4.6 accepts it without leaving standard speed. With the `anthropic` provider, or your own gateway in the `anthropic-messages` format, the models accepted by default are Claude Opus 5, Claude Opus 5.5 and Claude Fable 5.2. An agent on one of them asks for fast mode with `speed` set to `"fast"`.